Two pairs of field names matter when code parsing a Zoom Probe SDK final report runs into undefined values. One pair is `supportedFeatures` and `featureEntries`; the other is `basicInfo` and `basicInfoEntries`. A compatibility adapter for each pair is the recommended fix, together with a pinned SDK version and parser tests matched to it. That advice comes from "Probe SDK Common Issues", the troubleshooting guide in the partner-built Zoom plugin for Claude, under its report field mismatch entry.